Linked billing is a beta feature of Claude Platform that moves the cost of Claude usage inside a product onto the product's customers. Each customer pays for that usage through their own Claude organization. The developer has one job to finish first: registering the product as an OAuth app in the Claude Console. That setup is done a single time for the product, and no customer can link their organization until it has been done.